**Q: Someone told me a company cut production costs by 80% across its whole business by having Claude build travel itineraries. Is that the claim?**

The figure is right, but the scope was narrower. Chris Whyde, a Senior VP of Engineering and Data Science, said the work had already reduced production costs by 80% "in tested markets." His quotation appears under Claude on Amazon Bedrock, the option in which AWS fully manages Claude models, on Anthropic's "Claude on AWS" page. Whyde explained that by extracting geospatial data, meaning location-related information, from his company's vast content libraries, Claude rapidly built personalized travel itineraries. He said those itineraries would otherwise take his team days to craft manually.